**Getting history compacted when the SDK will not do it**

An agent loop written in PHP, Java, Go, C# or Python (v1.0 onward) can still have its growing conversation compacted once it reaches a token threshold. The work has to move to the server, because the Claude SDK tool runners in these languages have no support for client-side `compaction_control`. The runner itself stays in place. What changes is the request: its `context_management` parameter carries an edit, and that edit is named `compact_20260112`.